No entry appears when someone sets up a scheduled task, none when they change it, and none when they remove it. The conversations that the task's runs started are deleted along with the task, and that also leaves no entry. These gaps belong to the Activity Feed of the Compliance API. For a Claude Enterprise organization, a feed that is silent about scheduled tasks is not evidence that the tasks and their sessions are unchanged, and the deleted sessions are unrecoverable through the API.